**`cc-plugin-easel` isn't in my `/plugin` list. Is my install broken?**

*I searched for the charts mod in Claude Code and got nothing. Should I reinstall?*

A missing entry can simply mean your session doesn't meet the requirements. `cc-plugin-easel`, Claude Code's built-in charts mod, is on only in sessions that satisfy them. First confirm you searched the right place: the **Built-in** tab in `/plugin`, or the **Installed** tab before v2.1.333. Then check requirements such as these:

* **Sign-in**: a claude.ai subscription
* **Version**: Claude Code v2.1.321 or later, with Team and Enterprise needing v2.1.326 or later
* **Platform**: macOS or Linux outside WSL

These three are examples of the requirements, so start with them when the search finds no match.